**When a result includes `browser_state`**

`browser_state` appears at the end of a successful result from the SDK browser toolset and is absent from an error result. The SDK builds the block from the state report supplied by your driver, the code that operates the browser. More broadly, what Claude reads for a call follows from the value that the driver's member (the action Claude called, such as `navigate`) returned. The browser toolset class is in beta in the Anthropic Python and TypeScript SDKs.